No refund is available for an allowance that was never bought, and that is the case for one kind of credit on Claude plans. Subscribers on Max, Ultra, and Team receive it as part of the plan, and whatever is left expires when the billing cycle ends. These are the monthly API credits, which differ from usage credits, the kind that a subscriber purchases.